**Records for investigating a Claude for M365 crash or hang**

Windows, Office, and Claude each record what happened. Check these in order:

1. The user's time of the problem and chat transcript.
2. Windows records: Reliability Monitor, Event Viewer (event 1000 for a crash, 1002 for a hang), and Windows Error Reporting files.
3. The Office Telemetry Log, with add-in CPU and error events, which is off until an admin enables it.
4. Your OpenTelemetry collector, with a trace for every user turn.

The Windows and Office records exist on Windows only.